`inference.api: messages` changes three things on a self-hosted Claude Managed Agents server that uses the `bedrock` provider, compared with the default `invoke_model`:

- Model calls go to the Claude in Amazon Bedrock (`bedrock-mantle`) endpoint.
- The default of `inference.model_id_prefix`, the text placed before each model ID, becomes `anthropic.` in place of `us.anthropic.`.
- The server's AWS role needs `bedrock-mantle:CreateInference`, which replaces `bedrock:InvokeModel` and `bedrock:InvokeModelWithResponseStream`.

The setting is `bedrock` only, and its environment variable is `CMA_INFERENCE__API`.